A teammate sent Yusuf a raw HTTP example to reproduce an odd reply in their hiking-trail description app. The example expects a key in a header, but Yusuf logged in through his browser last week and has no key to paste.

Having run `ant auth login` with the `ant` CLI, he can call the Claude Messages API from cURL using that sign-in's access token. The command `ant auth print-credentials --access-token` prints it, and it travels as a bearer token in the `Authorization` header, replacing `x-api-key`:

```bash
curl https://api.anthropic.com/v1/messages \
  -H "content-type: application/json" \
  -H "Authorization: Bearer $(ant auth print-credentials --access-token)" \
  -H "anthropic-version: 2026-10-21" \
  -d '{
    "model": "claude-opus-5-6",
    "max_tokens": 1000,
    "messages": [
      {"role": "user", "content": "Describe a steep forest trail in two sentences."}
    ]
  }'
```

Only that one header differs from the API-key version. The URL, the JSON body, `content-type` and `anthropic-version: 2026-10-21` stay exactly as his teammate wrote them.